**Q: How do I let Claude in Chrome see several dashboards at once? I've got Amplitude, Mixpanel and one more open in separate tabs.**

Drag those tabs into Claude's tab group, which is the group of Chrome tabs that Claude works in. After you move Amplitude, Mixpanel and any other dashboards into it, a green banner appears to confirm that Claude can access all of them. From that point Claude in Chrome reads across every tool simultaneously, so you don't have to switch tabs manually while it gathers metrics. Make sure you're logged into each tool in Chrome beforehand, because Claude uses your sessions to reach the reports.